Nadia types a quick request to Claude in her team's Slack channel: fix the failing import. Her team has several codebases, and she soon notices that Claude is working in the web app when she meant the data pipeline.

Claude Tag chose for her because the request didn't name a repository. In that case Claude picks one from the channel's grants, the repositories allowed for that channel, and its pick may not be the one she intended. The fix is to start a new thread with the right repository named in the first message:

```
@Claude in `acme/data-pipeline`, fix the failing import.
```

Naming the repository up front is also how Nadia prevents the mix-up in later requests. If she needs another repository mid-thread, she can ask Claude to add it and approve with the **Confirm** button it posts.